**Code tab prompts and errors**

Clicking the **Code** tab in the Claude desktop app can bring up a prompt or an error instead of Claude Code. Each has its own fix:

- **Prompt to upgrade**: subscribe to a paid plan first. Pro, Max, Ultra, Team, and Enterprise are the qualifying subscriptions.
- **Prompt to sign in online**: finish the sign-in, then restart the app.
- **403 error**: work through authentication troubleshooting.